A Model Context Protocol (MCP) client normally gets a resource's contents from the server through `resources/read`, but in one case it may skip that request and retrieve the resource straight from the web. Version 2026-07-28 ties this option to the URI that identifies the resource. The condition is that the scheme of the `uri` is `https://`.